**What happens after a Claude Console invitation is sent**

Two things follow when an Admin sends invitations to a Claude Console organization. The invited people get an emailed invite, which they have three weeks to accept. They also show up in the organization's Members list right alongside the other entries. An Admin scanning that list can recognize these newly invited users by a badge that reads "Pending."